A bookkeeper for a roofing company suspects an assistant entered one supplier bill twice in Xero, yet nothing odd shows on the bank side. The month-end-prep skill in Anthropic's Small Business plugin explains why: in Xero, a bill keyed twice makes two unpaid documents and no bank line. The skill tells Claude to scan what each ledger actually holds when it looks for duplicates.

In Xero, that means scanning bills and invoices rather than bank lines. A pair qualifies when it has the same contact and same total, falls within 5 days, and is either both unpaid or has one paid inside the window. Zoho Books has the same shape, so invoices and expenses are scanned as documents. QuickBooks differs: the scan covers the transaction list, with split rows grouped by transaction id first.